`$client->beta->messages->toolRunner()` is the Anthropic PHP SDK's tool runner, a beta helper that stands in for a manually written tool loop. `StructuredOutputModel` classes are the same SDK's helpers for structured output. Through at least version 1.22.0, neither works with the Bedrock `MantleClient` or the Microsoft Foundry `Foundry\Client`. The Agent SDK is not available for PHP.

```php
$client->beta->messages->toolRunner()  // beta; arguments not shown
```